Getting Claude Code working again on Windows after an update left no `claude.exe` depends on whether `%USERPROFILE%\.local\bin` contains a `claude.exe.old.*` backup. Without one, reinstall in PowerShell using `irm https://claude.ai/install.ps1 | iex`. The same reinstall applies when the backup is renamed and `claude` keeps failing. With a backup, give the newest one its original name back and then confirm that `claude --version` prints a version number. This PowerShell line does the rename:

```powershell
Get-ChildItem "$env:USERPROFILE\.local\bin\claude.exe.old.*" | Sort-Object Name | Select-Object -Last 1 | Rename-Item -NewName claude.exe
```